`stop_sequences` is a Claude Messages API request parameter that lists custom strings at which generation ends. When Claude emits one of them, the response's `stop_reason` is `"stop_sequence"`, and a separate response field, `stop_sequence` (singular), holds the string that fired. Reading that field lets your code tell the listed strings apart. In the Python SDK:

```python
client = anthropic.Anthropic()
response = client.messages.create(
    model="claude-opus-5-6",
    max_tokens=1024,
    stop_sequences=["END", "STOP"],
    messages=[{"role": "user", "content": "Generate text until you say END"}],
)

if response.stop_reason == "stop_sequence":
    print(f"Stopped at sequence: {response.stop_sequence}")
```